**Cross-source keys in Claude Code managed settings**

Cross-source keys are managed settings that Claude Code reads from every admin source, whether `managedSourcesBehavior` is `"first-wins"` or `"merge"`. Examples include the sandbox locks, `forceRemoteSettingsRefresh`, and the per-variable `env` merge. The admin sources are the first three in the ranking: remote settings, MDM or OS-level policy, and managed settings files. The HKCU registry isn't an admin source, so it is excluded from this reading.